**Q: We expose models through gateway aliases, and since the January 2027 update Claude Desktop starts them at Medium effort. Why, and what can I change?**

Claude Desktop v20.24353.0 (2027-01-05) changed the default effort to Medium in third-party (3P) deployments for model names that the app can't match to a Claude model. Gateway aliases are one example of such names. Medium is often lower than the earlier default.

There are two controls. To start your default model at another effort level, set `defaultModelEffort`. To let users pick a level themselves, set `behavesAs` on that model's entry in `inferenceModels`.